`FileID` is the property of `FileDownloadParams` that tells the Anthropic C# SDK which file to fetch from the Claude API. The class lives in `Anthropic.Models.Files`, so the source file needs that `using` directive. Once the ID is set, the object goes to `client.Files.Download`:

```csharp
using Anthropic;
using Anthropic.Models.Files;

AnthropicClient client = new();

FileDownloadParams parameters = new() { FileID = "file_011CNha8iCJcU1wXNR6q4V8w" };
using var response = await client.Files.Download(parameters);
```

The awaited result is a binary `HttpResponse`.